**Q: Which type do I instantiate first in Claude for Foundation Models, and where does the reply text end up?**

Start with `ClaudeLanguageModel`, the entry point of this beta Swift package for the OS 27 betas. Give it a model and a credential, hand it to Apple's `LanguageModelSession`, and then treat the session as you would with any Foundation Models provider. The generated text is in `response.content`:

```swift
import FoundationModels
import ClaudeForFoundationModels

let model = ClaudeLanguageModel(
  name: .sonnet5,
  auth: .apiKey(ProcessInfo.processInfo.environment["ANTHROPIC_API_KEY"] ?? "")
)

let session = LanguageModelSession(model: model)
let response = try await session.respond(to: "Plan a 4-day trip to Buenos Aires.")
print(response.content)
```

The `.apiKey` mode shown here is meant for development. A shipped app needs App Attest or a proxy on your own back end.